**Log and progress notifications in the Model Context Protocol**

Some tools on a Model Context Protocol (MCP) server finish slowly. When Claude calls one that researches a topic or processes data, the person waiting typically sees nothing until the operation ends. Silence of this kind is frustrating because a tool that is working normally and a tool that has stalled look the same from the outside.

Logging and progress notifications close that gap. They let the server report on its work while the tool is still running, so users get real-time feedback in the form of progress bars, status messages and detailed logs. The feature is simple to implement, and its effect on the experience of a long-running operation is large.

Two parties share the work. The first is the server, which emits the notifications. In the Python MCP SDK, the channel for this is the `Context` argument, an object that is automatically provided to tool functions. A developer declares a parameter such as `context: Context` in the tool's signature, and the object offers methods for communicating back to the client during execution.

The second party is the client application, the program that connects to the server and calls its tools. A client sets up callback functions, meaning functions that run when a notification arrives, and those callbacks handle the incoming messages. Presentation is the client's decision: the server states what is happening, and the client application chooses how users see it.

This split explains how responsibility falls in a real project. The author of a slow research tool decides at which points in the work a message is worth sending through the context object. The author of the client writes the callbacks that turn those messages into something visible.